`ToolSearchToolRegex20251119` is the class that adds tool search to a request in the Claude API Java SDK. It comes from `com.anthropic.models.messages`, and the feature is non-beta. Its builder is given a `.type(...)` value from the class's nested `Type` before `.build()`:

```java
.addTool(ToolSearchToolRegex20251119.builder()
    .type(ToolSearchToolRegex20251119.Type.TOOL_SEARCH_TOOL_REGEX_20251119)
    .build())
```